**Q: I assumed only Anthropic's own built-in mods can write to my OpenTelemetry collector from Claude Code. Is my homemade mod shut out?**

No, your mod can do it too. Since Claude Code 2.1.333, any mod can send its own records to your OpenTelemetry collector. A mod here is plugin code that hooks Claude Code's events and calls its `$` APIs, and the changelog's wording is "any mod", with no limit to built-in or official ones. The records arrive under the name `claude_code.plugin_event`, which is the name to look for in the collector when you check what your mod has sent.